**My personal Claude API key died after I was moved off a project workspace, yet I'm still in the organization and the key hadn't expired. What happened?**

Most likely the key was scoped to that one workspace. Personal and service account keys are scoped either to a single workspace or to the organization, and the single-workspace kind works only in its own workspace.

That scope adds two more ways for a key to stop working: its owner loses access to the workspace, or the workspace is archived. You hit the first one, and remaining in the organization doesn't prevent it. A service account key scoped to one workspace follows the same rules. For your new project, create a key in the Claude Console that covers the workspace you now use.